**Q: Our Spring app is built on WebFlux and is heading to production. Should we stick with spring-ai-starter-mcp-client?**

WebFlux-based Java applications can use the WebFlux starter in its place. Swap the Model Context Protocol (MCP) client dependency in `pom.xml` for this one:

```xml
<dependency>
    <groupId>org.springframework.ai</groupId>
    <artifactId>spring-ai-starter-mcp-client-webflux</artifactId>
</dependency>
```

`spring-ai-starter-mcp-client-webflux` offers functionality similar to `spring-ai-starter-mcp-client`. The difference is its transport, a WebFlux-based implementation of Streamable HTTP, which is recommended for production deployments. The groupId stays `org.springframework.ai`, and the WebFlux starter is used instead of the standard starter.